Asked by his CIO for a launch plan by Friday, Omar, a change manager at an engineering consultancy on Claude Enterprise, has a blank slide titled "How we move everyone to one Claude."

The recommended rollout of the unified Claude experience, which merges Chat and Cowork, gives him three steps:

1. **Review.** Share it with IT, security, and procurement. The review covers two components: Claude chat and Cowork in the cloud.
2. **Pilot.** Use a sandbox organization or one role, after checking the egress, connector, sharing, and Computer access settings.
3. **Expand in waves.** Do this after two to four weeks of monitoring usage and feedback.

Omar should also note the date in the general availability email, since the experience turns on by default then unless an admin selects Keep disabled in Organization settings > Capabilities.